**`AADSTS90009` on refresh in Claude Desktop bootstrap sign-in**

Sign-in works the first time, and then the token refresh is rejected with `AADSTS90009`. In a Claude Desktop deployment that authenticates to a bootstrap server (the organization's HTTPS configuration endpoint) by PKCE with Microsoft Entra ID, this happens when the requested scope is `api://CLIENT_ID/.default` and one application serves as both client and resource. The initial authorize accepts that form, and the refresh grant does not. Dropping the `api://` prefix gives the correct bare-GUID scope, `CLIENT_ID/.default`.